# Worked example: a Claude Code worktree launched from a package directory

A developer works in a monorepo containing `packages/api/`, `packages/shared/`, and `packages/web/`, and usually starts Claude Code from `packages/api/`. She wants a refactor kept away from her main checkout, so she uses the `--worktree` flag, which opens the session in a new git worktree. With no further configuration, that worktree holds the whole repository.

**Step 1: narrow the checkout.** She adds a `worktree` key to the `.claude/settings.json` of her starting directory, next to the keys already there rather than over them:

```json
{
  "worktree": {
    "sparsePaths": [
      ".claude",
      "packages/api",
      "packages/shared"
    ]
  }
}
```

Now Claude Code checks out `.claude/`, `packages/api/`, and `packages/shared/` in place of the full tree.

**Step 2: follow the working directory.** Claude Code read `sparsePaths` from where she launched, before creating the worktree, and would read `symlinkDirectories` the same way. Afterward the session sits at the worktree root, not in `packages/api/`. Project settings now load from the worktree's copy of the repository root's `.claude/settings.json`. Her hooks and permission rules were in the package's settings file, so she puts them in the root file.

**Step 3: account for subagents.** Subagents are parallel Claude instances spawned for subtasks, and each one that runs in a worktree gets the lightweight checkout. One of hers edits `packages/api/` while another edits `packages/web/`. Since every worktree in a session uses the same `sparsePaths`, she lists both:

```json
{
  "worktree": {
    "sparsePaths": [
      ".claude",
      "packages/api",
      "packages/shared",
      "packages/web"
    ]
  }
}
```